A dental-supply wholesaler is choosing a Claude model for a new order-email parser that should run for a long time with little upkeep. The developer's notes sort models into just "works" and "doesn't work", which hides a difference that matters here.

Anthropic's lifecycle terms separate two early stages. An **Active** model is fully supported and recommended for use. A **Legacy** model will no longer receive updates and might be deprecated in the future. Deprecation is a possibility for a Legacy model and not a stated certainty. The two later stages are Deprecated (still functional, no longer recommended) and Retired (requests fail).

Because Active is the state Anthropic recommends for use, the developer builds the parser on an Active model such as `claude-sonnet-5-6` and replaces the two-column notes with the four official states.